**Key names in the `key` action**

The `key` action of the `computer` toolset in the Claude Messages API presses a key or key combination and treats key names as case-insensitive. Common names are supported, among them "Return", "Tab", "Escape", "Up", "Down", "Left", "Right", "Home", "End", "Page_Up", "Page_Down", "Delete" and "BackSpace". A name is supplied in the `text` field of the action's input, `ComputerKeyInput`:

```json
{ "text": "Page_Down" }
```